During an on-demand compaction request (Claude API beta `compact-2026-09-04`), the application has two obligations. It goes on taking turns using the complete conversation history, and it leaves everything already sent unedited. The summarized messages are dropped only later, on the first request after the signed `compaction` block arrives. Until that point the history changes only by having new turns appended.